**Finding the model requests and tools behind one agent turn**

To see which model requests, API-run tools, and outcome evaluations made up one turn of a Claude Managed Agents session, read the children of that turn's OpenTelemetry span. Each model request shows as `anthropic.model_request`. A use of bash shows as `anthropic.tool_use bash`, with `gen_ai.tool.name` set to `bash`, though some tool cases are exceptions that the tool span reference lists. Every outcome evaluation gets a span too, and a turn on another thread can be nested among them. The parent that contains all of these is `anthropic.session.turn`.